**Q: A colleague told me nothing can be done when Claude Fable 5 sends too few progress updates, since the model decides for itself. True?**

**A:** Only partly. Claude Fable 5 can skip the update before any tool call, but you have two ways to get more of these short between-tool notes on the Claude API.

1. Ask for updates in the system prompt.
2. Follow Anthropic's example "Reminding a quiet agent to send progress updates", which counts silent tool-calling steps and sends a turn-scoped system message asking Claude for an update.

Before trying either, confirm that the text is being returned. Progress updates are in beta, and the default `display` value of `"omitted"` leaves update blocks empty. Use `display: "updates"` with the `thinking-display-updates-2026-08-18` beta header to read them.